**multi-agent-swarm and ralph-loop: two uses of one settings file pattern**

multi-agent-swarm and ralph-loop are the two Claude Code plugins that the plugin-dev plugin-settings reference compares side by side. multi-agent-swarm keeps agent coordination state in `.claude/multi-agent-swarm.local.md`; its YAML frontmatter holds agent metadata, and its markdown body holds the task assignment. ralph-loop keeps loop iteration state in `.claude/ralph-loop.local.md`; there the frontmatter carries the loop configuration, and the body is the prompt to loop. Both files follow the `.claude/plugin-name.local.md` naming pattern.